Getting live reply text and a thinking-started signal on the same Claude Managed Agents stream takes two query values, one for each event type to preview. Each connection makes this request for itself when it opens. At a command line, wrap the URL in quotes or encode the brackets as `%5B%5D`, since a shell reads `[]` as a glob pattern. A quoted path looks like this:

```text
"/v1/sessions/{session_id}/events/stream?event_deltas[]=agent.message&event_deltas[]=agent.thinking"
```

The repeated parameter is `event_deltas[]`, the opt-in for the beta event deltas feature.